Before a Monday demo, Kenji, a solutions engineer at a real estate software firm, wants to check that the sign-in his agent relies on for an MCP connection is still good, and he wants to check it without waiting for the demo to reveal a problem.

For this, the beta Claude API for vaults has an endpoint called Validate an MCP OAuth Credential. It is a `POST` to the credential's path with `mcp_oauth_validate` at the end:

```
POST /v1/vaults/{vault_id}/credentials/{credential_id}/mcp_oauth_validate
```

The endpoint is meant for MCP OAuth credentials stored in a vault. Kenji needs two identifiers to call it: the vault's ID for `{vault_id}` and the credential's ID for `{credential_id}`. He types the final segment with underscores, exactly as `mcp_oauth_validate`.